Visitors who aren't signed in get a reduced view of someone's page on Claude: the owner's name, photo, and heart counts are left off. The full view includes those three along with the username, bio, links, achievements, collections, and added artifacts with view and reuse counts. In some regions the page can't be viewed at all. This is how a Claude profile behaves once it is public, a setting that needs a Pro, Max, or Ultra plan. The profile feature is in beta on Ultra plans.